The API reference for the Claude API is the endpoint-by-endpoint companion to `ant`, the API's command-line interface. No resource that `ant` exposes is missing from it. It describes the parameters specific to each endpoint, the fields that a request can contain, and the schema of the response that comes back. Its page for creating a message from the CLI is at https://platform.claude.com/docs/en/api/cli/messages/create. For a quick local list of resources, `ant --help` is available in the terminal.